A self-hosted sandbox for Claude Managed Agents places two things on infrastructure that the customer controls: tool execution and the sandbox filesystem. Memory stores are the exception. When one is attached to a session, Anthropic continues to store its contents, and a copy is made in the customer's sandbox for the session. Self-hosting the sandbox therefore does not move the storage of a memory store away from Anthropic.